**`mcp-servers.md` in the cowork-plugin-customizer skill**

`mcp-servers.md` is a reference file of the cowork-plugin-customizer skill, which belongs to the cowork-plugin-management plugin in Anthropic's GitHub repository anthropics/knowledge-work-plugins. Titled "MCP Discovery and Connection", it explains how to find and connect MCP servers while a plugin is being customized. It describes two tools for the job: `search_mcp_registry`, which searches the MCP directory for available connectors, and `suggest_connectors`, which displays Connect buttons so that users can install or connect MCPs.